Scans of drilled rock cores arrive at a geology lab's logging tool as very large files, and the upload check tests only file size before calling Claude. Three separate limits apply to each image in a Claude API request.

1. File size: 10 MB (base64-encoded) on the Claude API and on Claude Models on Google Cloud (Google managed), and 5 MB (base64-encoded) on Amazon Bedrock.
2. Dimensions: 8000x8000 px at most. A stricter limit applies to every image once the request contains more than 20 images.
3. Native resolution: each model has a long-edge limit and a visual-token limit (a visual token is a 28×28-pixel patch). An image above either one is normally downscaled before processing.

A scan can pass the first two checks and still be shrunk by the third, so the lab should check all three and resize or crop beforehand.